**Q: To delete a Skill with the Anthropic Go SDK, I have to remove every version first, right? I remember `client.Beta.Skills.Delete()` refusing otherwise.**

That was the behavior before version 1.68.0. In anthropic-sdk-go 1.68.0, released 2026-08-27, `client.Beta.Skills.Delete()` in the beta Skills service changed to delete a Skill together with all of its versions. Previously it refused the deletion while any version existed. If your code counted on that refusal as a safeguard, the same call now takes the versions with it.

The release also changed the method's return type. It became `BetaDeletedSkill`, replacing `BetaSkillDeleteResponse`, so code that names the old type needs updating when you move to 1.68.0 or later.